Claude Desktop on 3P can locate an identity provider's sign-in endpoints in two ways, both configured inside `inferenceIdpOidc` (available since version 2.7032.0). With OpenID Connect discovery, the administrator takes the HTTPS discovery URL, drops `/.well-known/openid-configuration`, adds a trailing slash when the discovery document's own `issuer` value has one, and enters the result as `issuer`. Without an issuer, both HTTPS endpoints are given explicitly, the authorization endpoint as `authorizationUrl` and the token endpoint as `tokenUrl`:

```json
{
  "inferenceIdpOidc": {
    "clientId": "<client-id>",
    "authorizationUrl": "https://<authorization-endpoint>",
    "tokenUrl": "https://<token-endpoint>"
  }
}
```